Priyanka wanted her local admin tool to open on a filtered view, so she pasted `http://127.0.0.1:5000/orders?status=open` into her preview settings. She got an error instead of the app.

The setting she edited is the `url` field in `.claude/launch.json`, which tells the Claude Desktop Code tab which address the preview opens. Localhost addresses open directly, just as the default port address does. They include `localhost`, any `*.localhost` subdomain, `127.0.0.1`, and `::1`. For security, such a `url` must be the server's origin alone, without a path or query, and its port has to match the entry's `port`.

A path, a query, or a mismatched port produces a configuration error that names the url and shows the fix. For Priyanka, `"url": "http://127.0.0.1:5000"` paired with `"port": 5000` meets the rules.